Anthropic might never read a response file if the workspace's storage is switched or removed too early in Enterprise Frontier Safeguards (beta). The safe order has three steps: answer every open Safety Case for the workspace, wait for those cases to close, and only afterward make the storage change. This order applies to both a workspace's safety data bucket and its Case bucket, which is where Safety Case and response files are kept.